Nadia's tool server is listed in Claude for Desktop, and she can see Claude trying to use it when she asks for a forecast. The attempt goes nowhere, and nothing tells her why.

For tool calls to a Model Context Protocol (MCP) server that fail silently in Claude for Desktop, three steps apply:

1. Look for errors in Claude's logs, found in `~/Library/Logs/Claude` on macOS and `~/.config/Claude/logs/` on Linux. The `mcp-server-SERVERNAME.log` file holds her server's stderr output.
2. Verify that the server builds and runs without errors. The Kotlin weather server from the "Build an MCP server" tutorial, for instance, runs directly with `./gradlew run`.
3. Try restarting Claude for Desktop, quitting it fully, since closing the window is not enough.

If none of that helps, the MCP debugging guide offers better tools and more detailed guidance.